On Claude Managed Agents endpoints, `anthropic-workspace-id` works as it does on the Messages API: the response header reports the `wrkspc_`-prefixed ID of the workspace that the credential resolved to. Reading it from the response to a session-creation call tells you which workspace that session belongs to. The accessors used to read the header from Messages API responses also read it from other Claude API endpoints.